**`client.beta.organization.apiKeys` in the Anthropic TypeScript SDK**

`client.beta.organization.apiKeys` is the beta namespace for managing an organization's API keys. `retrieve` takes only the key's ID and sends GET /v1/organizations/api_keys/{api_key_id}. `update` takes the ID plus a request parameters object (`{ ...params }`) and sends POST to that same path. Both return a `BetaAPIKey`. `list` sends GET /v1/organizations/api_keys and returns a `BetaAPIKeysPage`.

```ts
client.beta.organization.apiKeys.retrieve(apiKeyID) // -> BetaAPIKey
client.beta.organization.apiKeys.update(apiKeyID, { ...params }) // -> BetaAPIKey
client.beta.organization.apiKeys.list({ ...params }) // -> BetaAPIKeysPage
```